**Someone's upload was rejected as too large, and I found nothing about it in the Activity Feed. I thought Inference hooks logged every refused file?**

It doesn't. File checks, a beta part of Inference hooks for Claude Enterprise, add Activity Feed records in two cases: files your AI security server denied, and files that proceeded because no verdict could be obtained (recorded only with **Enforce verdicts** on and **Mode** set to **Allow the request**). Such a record says that it concerned a file and holds no other file data.

Three cases add no record: a file refused for its size, a file refused with no verdict, and a file that proceeds because Anthropic can't read whether your organization may use Inference hooks.